Knitters complain that custom sweater patterns from a craft app sometimes end halfway through the sleeve instructions. The developer had measured typical patterns and set `max_tokens` just above that length. The app calls Claude Opus 5.5 without a `thinking` parameter, and on Claude 5 and later models that leaves thinking on.

`max_tokens` caps a request's total output, and it counts Claude's thinking together with the response text. Tokens spent working out stitch counts come from the same allowance as the printed pattern, so a value sized for the pattern alone can run out early. A response that hits the cap reports this stop reason:

```text
stop_reason: "max_tokens"
```

The fix is to raise `max_tokens` until there is room for both the thinking and the finished pattern. Checking for that stop reason also lets the app avoid showing a cut-off pattern as complete.